Florists and venues email a wedding-planning app, whose inbox tool hands Claude the bare message body. Nothing distinguishes a florist's words from text that the app itself produced.

The app runs slow venue searches with async tools on the Claude Messages API, answering them with `status: "running"` and sending results later. While such a call runs, outside text in another tool's output can resemble its result. The application's code should therefore state, in the result that passes on third-party text, where that text came from. A Python sketch:

```python
def label_email(body):
    return "The following is the body of an email from an outside sender.\n\n" + body
```

The returned string goes into the inbox tool's `tool_result` block. Labeling lowers the risk of prompt injection, meaning instructions embedded by an attacker, but doesn't remove it, so a deposit payment still needs checks in the app's own code.